Model calls from a self-hosted Claude Managed Agents server on Docker Compose can pick up a base URL, key or token that was only meant for the operator's shell. Compose forwards `ANTHROPIC_BASE_URL`, `ANTHROPIC_API_KEY` and `ANTHROPIC_AUTH_TOKEN` from the terminal to the server, which uses whatever it receives. Clearing them before running Compose commands, for example during a rollback, prevents the handoff:

```bash
unset ANTHROPIC_BASE_URL ANTHROPIC_API_KEY ANTHROPIC_AUTH_TOKEN
```